`LONG_TERM` is the value that an IAM policy matches to block long-term bearer tokens (Amazon Bedrock API keys) used to call Claude on Amazon Bedrock. The policy has one Deny statement per endpoint. Every statement sets `Resource` to `*` and uses the `StringEquals` operator to require that the endpoint's condition key equals `LONG_TERM`. That key is `bedrock-mantle:bearerTokenType` for the `bedrock-mantle` endpoint and `bedrock:bearerTokenType` for the `bedrock-runtime` endpoint.